**Q: Any survey data on AI use among World Wide Technology staff, beyond Claude's user count?**

There is. Anthropic's Claude case study on World Wide Technology (WWT) cites what was then the company's most recent Great Place to Work survey. In it, the share of WWT employees using AI rose from 57% in 2025 to 80% in 2026, which puts WWT above the industry benchmark of 70%. Attitudes moved too: more employees said they are excited about AI, more trust that it is used fairly, and more find that AI tools help them. These figures describe employees' use of AI in general, while Claude's own number at WWT was about 9,000 users a month.